A legal-research assistant on the Claude API has a helper function that deletes old search results from the message array before each request. On a Claude model that runs the preserved-thinking check, its later thinking blocks are now invalid.

The check compares the conversation as the client sends it. A trim done in client code changes what is sent, so it counts as a history edit. The same trim done on the server does not count, because the sent conversation is unchanged.

On models that run this check, the safe way to clear old content is context editing, the Claude API's server-side clearing of old tool uses or thinking. Server-side compaction, which summarizes and continues, also does not count as an edit. The developer should remove the helper, send the history unmodified and let the server clear. Anthropic's Preserved thinking page lists the affected models.